Trap 1 in the QuickBooks report traps file of Anthropic's Small Business plugin concerns aging reports. These reports have to be constrained, for example with the `top_n` parameter, or they overflow the output limit. The catch is that the `summary` block of a constrained call is calculated over only the rows that came back. It carries no label marking it as partial, and the response gives no sign that it was truncated.